A conversation designer notices that people type clipped commands at support bots and wonders whether the habit ever fades. Anthropic's case study of ASAPP reports that it did with GenerativeAgent, ASAPP's automated customer service agent powered by Claude. Nirmal Mukhi, ASAPP's VP of AI Engineering, described the starting point: "As humans, we're used to speaking with automated systems in certain ways. We expect a very rigid, menu-driven system." According to the case study, customers moved from terse, command-like interactions to full, natural conversations within just a few exchanges. It also says the platform maintains context throughout a conversation, so customers don't have to repeat information. The case study does not specify which Claude model version GenerativeAgent used.